When a new Slack channel gets set up through the Claude Tag API but one of its settings is refused, the channel is left in place with nothing stored. Two routes recover from this once the setting is fixed: update the channel's settings, or repeat the setup request. The response is a `400` whose message has the form `settings.{setting}: {reason}`, naming the setting and why it was refused. Its code in `error.details.error_code` is `slack_channel_set_up_settings_refused`. The API is a beta for Claude Enterprise organizations.